From TypeScript, turning a general-purpose agent into a financial specialist means listing its skills in the same object that sets its name, model and system prompt. In the Claude Managed Agents beta, an Anthropic skill is referenced by name and a custom one by the ID the Skills API gave it. The object goes to `client.beta.agents.create`, whose result you await:

```ts
const agent = await client.beta.agents.create(
  {
    name: "Financial Agent",
    model: "claude-opus-5-6",
    system: "You are a financial analysis agent.",
    skills: [
      { type: "anthropic", skill_id: "xlsx" },
      { type: "custom", skill_id: "skill_abc123", version: "latest" },
    ],
  }
);
```